**Publishing a Skill version via `/v1/skills/<skill_id>/versions`**

The endpoint `https://api.anthropic.com/v1/skills/<skill_id>/versions` is where Act 4 of the research-desk workshop, in Anthropic's cwc-workshops repository, publishes a new version of its edgartools Skill. The request is a multipart `curl` POST with the headers `x-api-key`, `anthropic-version: 2023-06-01` and `anthropic-beta: skills-2025-10-02`. The upload folder name has to match the `name` in SKILL.md, here `edgartools-sec-data`.

```bash
curl -sS -X POST "https://api.anthropic.com/v1/skills/$(jq -r .skill_id desk.json)/versions" \
  -H "x-api-key: $ANTHROPIC_API_KEY" \
  -H "anthropic-version: 2023-06-01" \
  -H "anthropic-beta: skills-2025-10-02" \
  -F "files[]=@skills/edgartools/SKILL.md;filename=edgartools-sec-data/SKILL.md"
```